**The session-ID-generating code path in multi-version MCP SDKs**

The session-ID-generating code path is the part of a Model Context Protocol (MCP) SDK that creates session identifiers. Under SEP-2567 (created 2026-03-11), SDKs that support multiple protocol versions retain this path so that older versions keep working. It is no longer reachable once the negotiated protocol version, the version that client and server agree to speak, is the one SEP-2567 introduces. The code therefore stays in the SDK, and the negotiated version decides whether it can run.